Every second request from a gym chain's membership-reporting tool gets rejected. The first call works, Claude's script asks for data, and the follow-up carrying that data fails even though the history and results look right. The follow-up never says where the script is running.

In programmatic tool calling on the Claude API, Claude's code runs in a code execution container (tool version `code_execution_20260120` or later) and waits there for your tool's output. The paused response includes a `container` field with an `id`. While programmatic calls are pending, that ID is mandatory, and the API refuses a continuation that lacks it. With the Python SDK, pass it as `container`:

```python
response = client.messages.create(
    model="claude-opus-5-6",
    max_tokens=4096,
    container="container_xyz789",  # id from the paused response
    messages=messages,  # full history plus the tool result
    tools=tools,        # same array as the original request
)
```